**Trying to confine a Claude Tag call to one Claude Platform workspace**

Scoping a request to a Claude Platform workspace isn't possible in the beta Claude Tag API, which only Claude Enterprise organizations can use. No Claude Tag resource lives in such a workspace, because Claude Tag sits in claude.ai, apart from the Claude Console and from Claude Platform organizations, workspaces and API usage. A shared HTTP wrapper that attaches a workspace header to all traffic changes nothing on these calls: the API disregards `anthropic-workspace-id`.